**How to Build the P&L Sheet and Export the Summary for a month-end-prep Close Packet**

These steps follow the close packet format of month-end-prep, a skill in Anthropic's small-business plugin. The close packet is an xlsx workbook paired with a PDF summary.

1. Start the P&L (profit and loss) sheet as a formatted copy of the ledger's P&L for the target month. Give it two columns, Category and Amount. If prior-month data is available, add a month-over-month comparison column.

2. Enter the required rows in this order: Revenue subtotal, COGS (cost of goods sold) subtotal, Gross Profit, Gross Margin %, operating expenses by category with each on its own row, Total Operating Expenses, and Net Income. Set Gross Profit, Gross Margin % and Net Income in bold, and format Gross Margin % as a percentage.

3. Format amounts as currency with the business's ISO code. A bare symbol is never used. Show negative values in red. The reference gives these number formats:

```
"AUD "#,##0.00
"GBP "#,##0.00
"USD "#,##0.00
```

4. Produce the PDF. When running a script, use the Python library `xlsxwriter` or `reportlab`. Alternatively, have Claude render the content and export it through the Desktop connector's print-to-PDF capability. If no script is available, the user can print the PDF from the workbook's P&L sheet.

5. Put the ISO 8601 year-month (`YYYY-MM`) in both filenames, as in `close-packet-2024-03.xlsx` and `close-packet-2024-03-summary.pdf`. Save to the user's preferred path if one was given, and otherwise to the Desktop.